Searching for a delete call, a Python developer at a newsletter-writing service wants to take back the eligibility status recorded for one publisher. The publisher's Claude API requests have already stopped going out with zero data retention (ZDR), which has to happen first because clearing the status doesn't stop them.

The status is the ZDR eligibility mark on the publisher's user profile, and an update removes it. Use the same beta that set the mark, `platform-efs-attestation-2026-11-05`, and set `efs_edc_20261119` to `null`, written `None` in the Python SDK:

```python
client = anthropic.Anthropic()

profile = client.beta.user_profiles.update(
    "uprof_011CZkZCu8hGbp5mYRQgUmz9",
    policy_attestations={"efs_edc_20261119": None},
    betas=["platform-efs-attestation-2026-11-05"],
)

print(profile.policy_attestations)
```

Replace the `uprof_` ID with the publisher's own. In the response, `policy_attestations` no longer shows `efs_edc_20261119`. When ending ZDR, keep the mark if the customer also has Enterprise Frontier Safeguards through the platform.